Deleting a Claude account causes any linked banks to be unlinked without a manual step, once the deletion is processed. Moving to a Team or Enterprise organization has the same effect with different timing, since Claude unlinks the banks when the move is started. The banks in question are those connected through Personal Finance, a US-only beta that Pro, Max and Ultra plans include and that Free, Team and Enterprise plans do not.